**First week with the Claude API, using Python. What's the smallest check I should add so a refusal from Claude Opus 5.6 isn't treated as a normal answer?**

Compare the response's stop reason with the string `"refusal"` right after the call. Claude Opus 5.6 has safety classifiers that can decline a request, and a declined request comes back with that stop reason. In the Python SDK:

```python
response = client.messages.create(...)

if response.stop_reason == "refusal":
    # Handle refusal appropriately
    pass
```

The `...` stands for your usual request arguments, and `pass` is the placeholder for your own handling. Inside that branch, `stop_details.category` gives the refusal category if you want to react differently to each kind.